`mcpScheduledTaskApprovalLifetimeDays` set to `1` or more makes file approvals specific to each scheduled task in Claude Desktop on 3P 19.56994.0 or later. The user starts a run of the scheduled task and, in that run, approves exchanging files with the managed MCP server (a connector the organization deploys). The approval covers only that scheduled task and lasts for the configured number of days, even where `mcpPersistentAlwaysAllowEnabled` is `false`. Approvals from other sessions don't count. The same values also let users save approvals in scheduled tasks for other connector tools and for deleting files in a folder.